**Session versus scheduled deployment: same way to stop both?**

No, Claude Managed Agents uses a different method for each on Claude Models on Google Cloud (Anthropic managed). To stop a scheduled deployment (beta), pause it, update it, or archive it. To stop a running session, send the session a `user.interrupt` event. With a session, avoid sending a `user.message` event after the interrupt, and wait for the status to become `idle`. Revoking the creator's Google Cloud access stops neither kind of work, since access is checked only at creation. If one identity created both a nightly deployment and a session that is still running, pause, update, or archive the deployment, and interrupt the session.